**Does anything get validated when I click save on Data retention?**

Experienced with S3, new to Enterprise Frontier Safeguards. I'm about to pick our bucket for Safety Cases and adjust another setting on that page in the same edit. Will a badly configured bucket be accepted silently?

**Answer:** There is a check at save time. When you save a bucket under **Safety Case and Transcript storage** on a Claude Platform workspace's Data retention page, Anthropic verifies that the bucket is set up for Transcripts and Safety Cases. A refusal stops the whole save, so your other adjustment won't be stored either. Fix the bucket problem and save again. Before trying, look at the bucket's role names: in EFS (in beta), names starting with `anthropic-efs-<RoleDigest>-` mean that the bucket can receive these files, and fixed names mean that it can't.